**Which compliance event shows Claude Code losing access to a GitHub account's repos?**

Look for `github_app_installation_unlinked` in the Claude Compliance API feed at `GET /v1/compliance/activities`. Its object, `GitHubAppInstallationUnlinked`, is written when an installation of the Claude GitHub App or the Claude Approvals GitHub App is unlinked from your organization. An installation is the GitHub organization or user account on which the app is installed. After the unlink, the organization's Claude Code features can no longer work on that account's repositories through that installation. The opposite event, recorded when an installation is connected, is `github_app_installation_linked`.